Five rounds seemed like enough when a translation agency's developer hard-coded how many times to call Claude while importing glossaries into a desktop translation program. Short jobs now waste calls and long jobs stop halfway.

The computer use toolset (`computer_toolset_20260801`) on the Messages API works through an "agent loop", a cycle that repeats with no user input and lets the response indicate when work is finished. The application performs the actions Claude requested, sends the `tool_result` blocks in a new `user` message, and calls the API again. Claude Opus 5.6 (`claude-opus-5-6`) analyzes those results. If it determines that more actions are needed, the next response again has a `stop_reason` of `tool_use`, and the application runs another round. Once the task is complete, Claude sends the user a text response instead, and the loop ends there.